**Where it applies: scoping a Claude Tag bundle**

The switches under **Where it applies** decide which sessions can use a Claude Tag bundle, which is a named set of access such as connectors and allowed domains. A Claude Code session can use a bundle only where that bundle applies, including a session on a self-hosted runner behind the self-hosted Agent Proxy (public beta). To find the switches, go to **Organization settings > Claude Tag** on claude.ai, select the **Bundles** tab under **Claude's access**, and open the bundle.